**We don't use Managed Agents at all, just plain Messages API calls. Is an MCP tunnel any use to us?**

It is. An upstream MCP server that you expose through an MCP tunnel can be attached either to a Managed Agent or to the Messages API, so your setup is one of the two supported options. "Upstream" here means a server the tunnel's proxy forwards to, configured as a subdomain-to-URL entry under `routes`. With the sample MCP server in a Docker Compose deployment, for instance, the routed URL is `https://echo.<your-tunnel-domain>/mcp`.

Keep in mind that MCP tunnels on Claude Platform are in research preview, and you request access at https://claude.com/form/mcp-tunnels.